Creating a new workspace is the way to move Claude Platform traffic from one of your encryption keys to another, because the existing workspace keeps the key it was given. No option removes that key or substitutes a second one. If all you need is fresh key material inside the key you already use, rotation is supported and the workspace can stay as it is. These rules govern a customer-managed key (CMEK), which you hold in AWS KMS, Google Cloud KMS or Azure Key Vault.